Priya runs a small bakery supply business and has written a Node.js program that reports stock levels as an MCP (Model Context Protocol) server. She wants her Claude chatbot to start that program and talk to it, without opening a second terminal by hand.

The `connectToServer` method from the MCP "Build an MCP client" TypeScript tutorial fits. It needs the TypeScript MCP SDK 2.0.0 or higher and Node.js 24 or higher. The method belongs to the `MCPClient` class, where `this.mcp` is the SDK's `Client`. It receives one string array: the first item is the command, and the rest are its arguments.

```typescript
async connectToServer(serverCommand: string[]) {
  this.transport = new StdioClientTransport({
    command: serverCommand[0],
    args: serverCommand.slice(1),
  });
  await this.mcp.connect(this.transport);
}
```

Priya passes `["node", "stock-server.js"]`, so `node` becomes `command` and the file name becomes `args`. The tutorial's full method also lists the tools, then logs and rethrows any error.